Base44's Discord community kept recommending Claude, especially for UX (user experience) improvements and for getting apps started, the Base44 team said in Anthropic's case study. One user put it this way: "If I want a UX change, I use Claude." The feedback informed the architecture of the multi-model app-building platform, which routes design and UX tasks to Claude automatically.